**`anthropic::types::messages` in the beta Rust SDK**

`anthropic::types::messages` provides `MessageCreateParams`, `MessageParam` and `Model` in Anthropic's Rust SDK (beta) for the Claude API. The builder sets the model, `max_tokens` and messages, `client.messages().create(params).await?` sends the request, and `message.text()` reads the reply's text.

```rust
use anthropic::{
    Client,
    types::messages::{MessageCreateParams, MessageParam, Model},
};

#[tokio::main]
async fn main() -> anthropic::Result<()> {
    let client = Client::from_env()?;
    let params = MessageCreateParams::builder()
        .model(Model::ClaudeOpus5_6)
        .max_tokens(1024)
        .messages([MessageParam::user("Hello, Claude")])
        .build();
    let message = client.messages().create(params).await?;
    println!("{}", message.text());
    Ok(())
}
```

`Client::from_env()?` creates the client, and `Model::ClaudeOpus5_6` selects Claude Opus 5.6.